**My upload to Claude's Files API succeeded in Go. What value do I keep so that I can point a later message at that file?**

Keep the `ID` field of the metadata that `client.Files.Upload` returns. That value is the `file_id`, the identifier that subsequent message requests use to reference the uploaded file. With the Anthropic Go SDK (1.65.0 or later, no beta header), it looks like this:

```go
f, _ := os.Open("./upload_me.txt")
defer f.Close()

meta, err := client.Files.Upload(ctx, anthropic.FileUploadParams{
    File: anthropic.File(f, "upload_me.txt", "text/plain"),
})
// meta.ID is the file_id to reference in subsequent message requests
```

Store `meta.ID` wherever your application will build those later requests, and supply it as the `file_id`.